**My coordinator settings reset after I swapped the advisor**

*A teammate told me I only had to send `type` and `advisor` to change the advisor's model on a Claude Managed Agents agent. I did that, and other settings in my `multiagent` block went to defaults. What happened?*

Your teammate described the rule for a different block type. Sending only `type` and `advisor` preserves the other settings when the `multiagent` block has type `multiagent_20261001`. With type `coordinator`, each setting missing from the update takes its default.

The right procedure for a `coordinator` block in Claude Managed Agents (beta) is to retrieve the agent, take its whole `multiagent` block as returned, replace the model of the advisor (the second model that the agent consults), and send the entire block in the update.